Set Up Slack Channel is a beta Claude API endpoint that sets a Slack channel up for Claude Tag and returns the channel with its identifier.

```
POST /v1/organizations/claude_tag/slack_channels
```

The request can be repeated. When the channel is already set up, the endpoint returns the existing channel, and this holds however the setup happened: in claude.ai, through Claude's first use in the channel, or by an earlier request.